A wait of 1-2 minutes is what the Claude Cookbook's financial Skills notebook tells users to expect when Claude produces five slides for a portfolio review. After the title slide come a performance summary, a sector allocation slide, a risk analysis and a set of recommendations. The estimate applies to the notebook's investment committee presentation, generated through Anthropic's PowerPoint skill with `skill_id` `"pptx"`.